Developers signed in to a Claude apps gateway can see contracted rates in Claude Code's status line, `/usage`, and OpenTelemetry figures. Three things must hold: the gateway server runs v2.1.268 or newer, the client runs v2.1.242 or newer (v2.1.271 for a markup to show), and a `managed` policy matches the developer. Anyone left unmatched gets no managed settings, so their figures remain at list price. The gateway delivers the rates from its `pricing` block inside each policy as the `modelPricing` managed setting.